The `items` list of the `anthropic_beta_claude_tag_bundles` data source, part of the public beta Anthropic Terraform provider, holds one entry per Claude Tag Bundle. Each entry has six attributes, all read-only and all of type String: `id`, `display_name`, `description`, `instructions`, `created_at` and `updated_at`. The last two are times: `created_at` is when the Bundle was created, and `updated_at` is when it last changed.